What a company does is set out in its privacy policy, and what a user agreed to is set out in consent screens such as settings toggles, onboarding consents and "we've updated our policy" dialogs, so the two ought to line up. Sector-specific notices need attention as well: COPPA direct notices, FERPA directory notices, HIPAA NPPs (Notices of Privacy Practices) and GLBA privacy notices carry separate update duties and separate requirements to stay consistent with the general policy. Both points are made by policy-monitor, a skill within Anthropic's privacy-legal plugin.